# How to draft a long prompt in Claude Code

These steps cover writing a detailed request in an interactive Claude Code session, with a screenshot attached.

1. **Move to your editor.** Press `Ctrl+G`, or the readline-native `Ctrl+X Ctrl+E`, to open the prompt in your default text editor. The same keys open a custom response for editing.

2. **Keep Claude's last reply in view.** In `/config`, turn on **Show last response in external editor**. Claude's previous reply then appears above your prompt as lines commented with `#`. You don't need to delete them, since Claude Code strips the comment block when you save.

3. **Paste the screenshot.** With the image on the clipboard, press `Ctrl+V`, `Cmd+V` in iTerm2, or `Alt+V` on Windows and WSL. An `[Image #N]` chip lands at the cursor, so you can refer to the image by its position in the sentence. WSL binds both `Ctrl+V` and `Alt+V`; choose `Alt+V` if the terminal intercepts `Ctrl+V`.

4. **Park the draft when something else comes up.** `Ctrl+S` stashes the text and empties the prompt. Once the prompt is empty again, a further `Ctrl+S` restores the text, cursor position, pasted content, and input mode. A stashed shell command, which is one entered with `!`, returns in shell mode.

5. **Discard the draft but keep a way back.** Outside vim mode, pressing `Esc` twice clears the text and saves it to history, where `Up` recalls it.

Double `Esc` does something else on an empty prompt. It opens the rewind menu, which restores or summarizes code and conversation from a previous point. Vim mode users open that menu from NORMAL mode.